**Q: Can I put today's date in `anthropic-version` so my Claude Compliance API client always gets the newest behavior?**

No. The value looks like a date, but it names an API version, and only available versions are accepted. When the `anthropic-version` value is not an available version, every Compliance API endpoint responds with a 400 `invalid_request_error`. An empty value gets the same 400 on every endpoint, so sending the header with nothing in it is no workaround either.

A computed date will therefore fail unless it happens to match an available version. Choose a version that is available and set it as a fixed value, for example:

```bash
-H "anthropic-version: 2026-10-21"
```

If all of your `/v1/compliance/*` calls return 400 `invalid_request_error`, check this header's value first.